**What a single request can carry on Claude Models on Google Cloud (Google managed)**

Google operates Claude Models on Google Cloud (Google managed) as part of Google Cloud's Agent Platform. Two separate ceilings bound each request, one measured in tokens and one in bytes.

The token ceiling is the context window. Claude 4.6 and later models, such as Claude Opus 4.6 and Claude Sonnet 4.6, have a 1M-token window on this offering, and so does Claude Mythos Preview. Every other Claude model, Claude Haiku 4.5 for example, has 200k tokens.

The byte ceiling belongs to Agent Platform, which caps a request payload at 30 MB. A request that holds large documents or many images might reach 30 MB while it is still under the token limit, so a 1M-token window does not guarantee that a big upload fits.

Certain ways of supplying content are unavailable here. The Files API is not supported, and images and documents cannot be given as URL sources. Three server-side tools are also missing: code execution, web fetch, and advisor. The web search tool, by contrast, is supported, as are the bash, text editor, memory, computer use, and browser use tools. Web search and web fetch have similar names, so check which one your code declares.

One request parameter is off the table as well. Server-side fallback, which is configured through `fallbacks`, does not work on the Google-managed offering. An application that wants fallback behavior uses the client-side fallback pattern in its place.